Two teams can make the same cost cut on the Claude API and see different damage. One runs research and knowledge work, where Anthropic's runs found quality almost level from setting to setting. The other runs long-horizon coding, where those runs found a real tradeoff, with pass rate falling by single digits per step and cost per task falling substantially. The setting both teams lowered is effort (`output_config.effort`, on models that have it), which governs thinking and tool-call depth. The published pattern is directional and differs by model.